# Tasks in the Model Context Protocol: What SEP-1686 Introduced

The Model Context Protocol (MCP) proposal SEP-1686, titled "Tasks", was created on 2025-10-20 by Surbhi Bansal and Luca Chang. It is a Standards Track proposal, it had no sponsor, and it has reached Final status.

The proposal answered two gaps in how MCP handled tool calls at that time. The first concerned status. A tool call could be passed a progress token, which tied it to MCP's progress tracking and let the host application receive updates through notifications. The client, however, had no means of asking for the status itself. If a call was dropped on the server, the client could not tell whether a response or a notification would ever come. The second gap concerned results. Once a tool call had completed, a client could not explicitly retrieve its result. A dropped result forced the client to call the tool again, a poor outcome for tools expected to take minutes or more.

SEP-1686 introduced two linked concepts to close these gaps: the task primitive and its associated task ID. With the task ID, a client can query both the state of a task and its results. That ability is time-limited. It lasts up to a duration after completion that the server defines, so results are not promised indefinitely.

The task primitive is designed to augment other requests, and tool calls are one example of such requests. The resulting execution pattern is called "call-now, fetch-later": the request is made at one moment and its outcome is collected at another. The pattern is meant to work across all requests, provided that the server supports the primitive.